**Destroy behavior: workspaces, service accounts, federation, telemetry**

`anthropic_workspace` and four other organization resources of the Anthropic Terraform provider respond to `terraform destroy` as shown below, provided that deletion protection (on by default for some resources) doesn't stop the command with an error.

| Resource | Result |
| --- | --- |
| `anthropic_workspace` | Permanently archived, with its Developer API keys |
| `anthropic_service_account` | Permanently archived, with its service account keys |
| `anthropic_federation_issuer` | Permanently archived |
| `anthropic_federation_rule` | Permanently archived |
| `anthropic_telemetry_destination` | Deleted |